Oluwaseun leads a team whose members use Claude Code in different places: some in the terminal, some in VS Code, one in the desktop app. He has heard that long server jobs can now run in the background and wants to know who can use that.

The feature is MCP tasks, in which Claude Code moves a tool call that an MCP server runs as a task to the background while Claude keeps working. As announced on Nov 6, 2026, it was in public beta in the Claude Code terminal only. VS Code and the desktop app did not have it yet. The terminal users also face two server conditions: the MCP server must support tasks, and it must be connected on protocol revision 2026-07-28.